# Checklist: auditing a Claude Code setup that uses Bash sandboxing

Bash sandboxing limits the file writes and network hosts of the shell commands Claude runs in Claude Code. Each item below covers something to verify after turning it on.

- [ ] **Home folder reads.** Files in your home folder are readable to sandboxed commands by default. On Claude Code v2.1.257 or later, confirm whether a settings file sets `permissions.blockReadsOutsideWorkingDirectories` to `true`. The key limits reads in the home folder and in common mount points, such as `/mnt`. Working directories and some files that Git and Claude Code need stay readable.

- [ ] **File tool behavior.** With that key set to `true`, Claude's file tools, such as Read and Grep, also refuse most reads outside your working directories. The block is not total: some files stay readable, and in some cases it skips sandboxed commands.

- [ ] **Denied writes.** Sandboxed writes to some configuration files can fail. Run `/sandbox` and check the **Writes denied** row on the **Config** tab to see more such paths for the session.

- [ ] **Configured programs.** List your command hooks, local MCP servers, plugin LSP servers and monitors, mods, status line command, and `apiKeyHelper` script. Programs like these can run with the same access you have on your computer, even while sandboxing is on.

- [ ] **Git data.** Parts of the repository's `.git` folder are writable from inside the sandbox. Malicious files planted there may cause git to write files or run programs outside the sandbox the next time you, Claude Code, or CI runs git. Confirm that one mitigation is in place: auto mode with the regular permissions sandbox mode, or blocked writes to `.git`.